Every morning before his radio segment, Tomás needs a quick read of the whole cryptocurrency market: whether it is up or down overall, which themes are drawing money, and which coins people are talking about or that moved sharply today.

With the CoinGecko connector added to Claude, he can get each of these. The connector, listed in the Claude marketplace, tracks the overall market with a global snapshot. It shows which sectors and narratives are leading, with DeFi (decentralized finance) given as an example of such a narrative. It also surfaces today's trending coins and the top gainers and losers. Its tool list includes get-global-market, get-categories, get-trending and get-top-gainers-losers. Tomás can ask Claude for the global snapshot first, then the leading sectors, then the day's trending coins and biggest movers, and build his segment in that order.